**Max number of cache breakpoints on the Claude API? And when would I want more than one?**

Four. A prompt can define up to 4 breakpoints, each set with a `cache_control` parameter that marks where prompt caching writes.

More than one is needed in only three situations. First, a growing conversation may push your breakpoint 20 or more blocks beyond the last cache write, which leaves the earlier entry outside the lookback window where it can be found. Second, sections may update at different frequencies: system instructions that rarely change and RAG (retrieved document) context that changes daily can take two breakpoints and be cached separately. Third, you may need explicit control over what gets cached to optimize cost. Otherwise a single breakpoint after the static content usually does the job.